An interactive-fiction editor swaps a character's name throughout past messages whenever the author renames someone. After the move to Claude Fable 5.2 on the Claude API, those requests fail with a 400. The developer removes the beta header, hoping the check goes away with it, and the error stays.

This matches what was observed on 2026-11-25 for the preserved-thinking prefix check, which compares the conversation before each replayed `thinking` block with the one recorded in its `signature`. On Claude Fable 5.2, an edited history returned a 400 with `prefix_mismatch_behavior` set to `"error"`. It also returned a 400 with the field unset, with or without the beta header. In `"drop_block"` mode, the result was a drop with reason `prefix_binding_mismatch`.

The editor can set `"drop_block"` and lose those blocks, or append the rename as a new message.